**Where the `fallbacks` parameter is not available**

`fallbacks`, the beta Claude Messages API parameter that re-runs a declined request on another model within the same call, does not work everywhere. The Batches API rejects it. It is unavailable on Amazon Bedrock, Vertex AI and Microsoft Foundry. For Claude Platform on AWS, Anthropic's documentation does not list it.